**Startup check fallback on Bedrock and Agent Platform**

The startup check in Claude Code comes before a fallback on Amazon Bedrock and Google Cloud's Agent Platform. When the default model turns out to be unavailable, users see a notice after the check, and the session falls back to an earlier version of that default model. A further step covers Opus: if the default is an Opus model and no Opus version is available, the session falls back to the default Sonnet model.